**Where agent credentials are stored in the Claude API**

Agents sometimes need credentials while a session is under way. The Claude API resource that holds credentials for that purpose is the vault, which is a beta feature. In API responses a vault is represented by an object named `BetaManagedAgentsVault`. A developer who sees that name as a return type, as on the beta endpoint for archiving a vault, is looking at a store of credentials meant for agents in sessions.